Every so often, Callum's test script fails at its JSON parsing step with nothing to parse. He had assumed that starting a Claude session always prints a JSON result.

With Claude Code v2.1.224 or later, `claude -p "<prompt>" --environment <environment-id> --output-format json` dispatches a session to a self-hosted environment (public beta, Team and Enterprise plans) and has three kinds of outcome. A created session prints one line such as:

```json
{"ok":true,"session_id":"session_...","title":"...","url":"...","pool_id":"..."}
```

Failed session creation prints this line and exits with status 1:

```json
{"ok":false,"error":"..."}
```

Some earlier errors, such as cloud sessions being unavailable for the organization or a missing prompt, go to stderr with no JSON line and also exit with status 1. Callum's script should check the exit status, keep stderr, and allow for the JSON line being absent.